**One null check that has to stay**

Diego is cleaning up a TypeScript Agent SDK project and writing a helper type that strips `null` from every token statistic. A teammate on an older dependency also reports that one field Diego uses doesn't exist on her machine.

The SDK already supplies the helper. `NonNullableUsage` is a version of `Usage`, the token usage statistics type, with every nullable field made non-nullable except `fallback_credit`, which can still be `null`:

```typescript
type NonNullableUsage = {
  [K in keyof Usage]: K extends "fallback_credit"
    ? Usage[K]
    : NonNullable<Usage[K]>;
};
```

Diego can drop his own type, but he keeps the null check on `fallback_credit`. His teammate's problem has a separate cause. Whether `Usage` carries `fallback_credit` at all depends on the installed `@anthropic-ai/sdk`, which added it in 0.115.0, so her copy of that package needs to be at that version or later.